**Refetching every project hourly to spot one edit**

After noticing that modified timestamps didn't reveal budget-code edits, a robotics lab's developer began pulling full details for all claude.ai projects each hour and diffing them.

The observation was right: in the Compliance API for Claude Enterprise, changing a project's tags might leave `updated_at` untouched. The Activity Feed has a direct signal, the `claude_project_tags_updated` activity, and reading it replaces the hourly sweep.

That activity lists the IDs of the tag keys that changed (prefix `tkey_`). A key's text and its value never appear in it. For current values, call Get project details and read the `tags` object, which maps each key to its value, such as `{"cost_code": "CC-4410"}`. To turn a `tkey_` ID into text, get the tag key by its ID with an Enterprise Admin API key that has the `read:project_tags` scope.